**Proactive** is the category on the Claude Tag analytics page (`claude.ai/analytics/claude-tag`) for work that Claude picked up or started on its own in a Slack channel, before anyone addressed it. It is a billed category. When Claude starts a working session by itself, that session bills to the organization's usage balance and is counted under Proactive. Merely reading a channel is different: that falls under Monitoring and isn't billed.